Jonas has changed a GPLv3 video program to suit his hobby of restoring old films, and he wants to publish his edited code. He had hoped to put his new module in a separate package under different terms.

Section 5 of the GNU General Public License v3.0 permits conveying a modified version in source code form under the terms of section 4, which governs verbatim copies, plus further conditions. The work must carry prominent notices stating that he modified it, with a relevant date. It must also carry prominent notices that it is released under the license and any conditions added under section 7.

Separate packaging does not help him: the entire work, as a whole, must be licensed under GPLv3 to anyone who comes into possession of a copy, regardless of how its parts are packaged. This text appears in `THIRD_PARTY_NOTICES.md` of anthropics/skills, for FFmpeg 7.0.2.